Suppose a weekly scan turns up two items: a paper confirming an already known result on a new benchmark, and an engineer's blog post describing what broke after shipping to production. One Claude Managed Agents quickstart instructs its agent to treat the paper as noise and the post as signal. That filtering rule sits at the end of the `agent.md` instructions for Field monitor, the template that writes a what-changed brief every week.